Defensive code has piled up in the client of an astronomy-club Q&A bot. It keeps a growing set of finished message IDs in case a late fragment overwrites a completed answer, and it guards against a message being announced twice.

On a single stream connection, Claude Managed Agents rules out both cases for event deltas (beta, header `managed-agents-2026-04-01`), the live previews of agent events. A connection emits at most one `event_start` for each `event_id`. The buffered event, such as the complete `agent.message`, is the last thing that connection delivers for that `id`.

The client can therefore create preview state on `event_start` without a duplicate check and free it as soon as the buffered event arrives. The guarantee is stated for each connection. Since the buffered event might never arrive after an error or interruption, also close leftover previews on `span.model_request_end`.